Which should come first in an iOS app built on Zoom's Meeting SDK: joining a meeting or starting one as host? Joining comes first, using the default UI, and it should be stable before anything more is added. Host-start and advanced features follow only after that. This ordering opens the practical guidance in the Meeting SDK iOS Guide, a file in the partner-built Zoom plugin for Claude in anthropics/knowledge-work-plugins.